# Questions and answers: the Claude Desktop on 3P offline installer

**Who needs it?**
Organizations that install Claude Desktop on third-party (3P) on networks with no access to `downloads.claude.ai`. On Windows and Linux, the offline package can also replace a standard package.

**What does a deployment involve?**
After a check of the system requirements, there are four steps. Download the installer on a machine that has a connection. Turn off automatic updates. Turn off the model catalog or mirror it. Finally, move the installer across the network boundary with the software-distribution process you already use.

**Is anything extra required for Linux?**
Yes. The Ubuntu package, which is in beta, has a signature that you download along with it and check.

**Do all Windows devices get the same treatment?**
No. A device without Claude Desktop has the package provisioned for all users. A device that already has the standard package follows the standard-to-offline replacement procedure, which depends on how many packages are installed and on their `Version`.

**What if a Windows device lists more than one installed Claude package?**
Each user signs out of Windows, signs back in, starts Claude Desktop, and selects **☰ > File > Exit**. Then list the packages again in an elevated Windows PowerShell session.

**And if several packages remain, or the listing looks unusual?**
The recognized cases are one provisioned package with an older version, one package with the same version, and multiple packages. For any other result, or when more than one package persists after the sign-out cycle, leave everything installed and contact your Anthropic representative.